Since a tunnel to a private MCP server is tied to exactly one workspace, the choice of workspace comes before creation. A developer using MCP tunnels on Claude Platform (research preview) needs a Claude Console role able to manage them. With that role, the developer goes to `platform.claude.com/workspaces/default/resources/mcp-tunnels`, chooses the intended workspace from the sidebar's workspace picker, and only then presses **New tunnel** and enters a name.